**A no-match message for a Claude Code command that works**

Claude Code can display `No commands match "/name"` while you are partway through typing a command that you are able to run. Typing the first part of `/heapdump` produces this result whenever those letters fit no visible command. Continue to the last letter and the entry shows up in the `/` menu. The cause is that `/heapdump` is a hidden command, a kind that Claude Code never surfaces from an incomplete name.